# Change request: probe, log, and shutdown settings for a self-hosted Claude Managed Agents test server

**Proposed addition to the server's YAML settings file**

```yaml
server:
  shutdown_delay: 20s
  max_connections: 500
logging:
  format: json
  level: warn
health:
  check_interval: 30s
  upstream_affects_readiness: false
```

**Effect of each line**

| Key | Default | New behavior |
| --- | --- | --- |
| `server.shutdown_delay` | `0s` | After a stop signal, the server serves for 20 more seconds while its readiness probe says `not_ready`. The ceiling is `5m`. |
| `server.max_connections` | `0` (no limit) | At most 500 connections stay open at once on `server.addr`, which keeps its default of `127.0.0.1:8400`. |
| `logging.format` | `text` | Logs are written as JSON. |
| `logging.level` | `info` | Only `warn` and `error` entries are logged. `debug` is the other available level. |
| `health.check_interval` | `60s` | The inference credential is checked twice as often. The floor is `5s`. |
| `health.upstream_affects_readiness` | `true` | A credential that the inference provider rejects no longer makes the readiness probe answer `503`. |

**Left unchanged.** `logging.errors` stays `false`, so the error messages of `4xx` and `5xx` responses remain out of the log. Those messages can quote client-sent values.

**Risks**

1. Event streams, worker polls, and health probes all count toward the 500. Connection 501 waits until another one closes or its client gives up. If this file is reused on Kubernetes, a pod whose probes wait too long is restarted by the kubelet.
2. A change to the settings file takes a restart. This server has never set `store.backend`, so it runs on the default `memory` store, and the restart will erase its data. Data that has to outlast restarts needs `store.backend: postgres`.